**Q: Is Claude's tool search a first-party API exclusive, or does it work through cloud providers? Any gotchas?**

It isn't exclusive. The tool search tool, which lets Claude find and load tool definitions on demand, is stable on the Claude API, Amazon Bedrock, Claude Platform on AWS and Microsoft Foundry. It is also stable on Claude Models on Google Cloud, in both the Anthropic managed and the Google managed offerings. The gotcha sits on Amazon Bedrock's bedrock-runtime. Tool search is stable there as well, but it is available through the InvokeModel API and not through the Converse API. Code that reaches Claude on bedrock-runtime via Converse has to use InvokeModel to get tool search.